Handing over a task and stepping away while the work continues is one of the uses Anthropic described for an app it announced as a research preview on October 21, 2026. In that app, Claude carries out what the user gives it, raises the things that need the user's attention, and is able to act in apps the user has connected. Anthropic calls the app Claude Duet and describes Claude's role in it as that of a proactive agent.